**Q: About to run Anthropic's Python sample that retries refused batch requests. What must I set first, which model gets the retries, and what will it print?**

Set the environment variable `MESSAGE_BATCH_ID` to the ID of a Claude Message Batch that has ended. The sample reads it like this:

```python
batch_id = os.environ["MESSAGE_BATCH_ID"]
```

It also holds a `prompts` dictionary keyed by `custom_id`, since results omit the original request. Every refused prompt is resent as a user message with these params:

```python
"params": {
    "model": "claude-opus-4-8",
    "max_tokens": 1024,
    "messages": [{"role": "user", "content": prompts[entry.custom_id]}],
},
```

So the retries go to `claude-opus-4-8`, with `max_tokens` at 1024. The output is the new batch's `id`, printed only when the `retries` list contains something:

```python
if retries:
    batch = client.messages.batches.create(requests=retries)
    print(batch.id)
```